Friday afternoon at a garden center chain, an engineer proposes wiping the old signing keys now and finishing the job on Monday.

Splitting the work that way is risky on a Claude Enterprise MCP tunnel. Deleting the stored certificate authority (CA) that setup created can't be undone, and nothing can renew the server certificate until setup passes. Deletion and setup belong back to back, and deletion waits until the tunnel has room for a new CA under its limit of two.

On Helm, patch the CA entries out of the Secret:

```bash
kubectl -n mcp-tunnel patch secret mcp-tunnel \
  -p '{"data":{"ca.crt":null,"ca.key":null,"ca-pending.crt":null,"ca-pending.key":null}}'
```

On Docker Compose, remove the files from the deployment directory:

```bash
sudo rm data/ca.crt data/ca.key
```

Run setup immediately after either command. These commands are only for installs where no certificate was supplied at deployment.